Adding a second host to a header-only environment-variable credential in a Claude Managed Agents vault gives that host header-only substitution too. Which hosts may be targeted and which request parts get the secret are independent choices, and the choice of parts spans every permitted host.

```json
"networking": { "type": "limited", "allowed_hosts": ["api.notion.com"] },
"injection_location": { "header": true, "body": false }
```

Hosts are set by `allowed_hosts`. The header and body switches belong to `injection_location`.